**I've made plenty of one-off artifacts with Claude. If I want one my team opens every day, I assume I build it once and it needs no further care?**

That assumption is mistaken. Kevin Martin's article "How the Claude Code team uses Artifacts" (December 16, 2026) calls this kind a living artifact, one that provides lasting value and is viewed often, and says living artifacts need upkeep. He gives this example of how to ask Claude for one:

```
Make an artifact my team can use daily. Pull live data from [connector], and show when the data was last refreshed.
```

Fill in the bracket with the connector that supplies your data. The prompt requests both live data and a visible last-refresh time.